**One operation, typed inputs, typed outputs**

For a model to invoke an operation on a server, the shape of what goes in and what comes out has to be spelled out. The Model Context Protocol (MCP) handles this by describing each callable operation with a schema and by relying on JSON Schema as its validation format. Every such interface covers exactly one operation. These single-operation, schema-defined interfaces that models call are MCP tools.